# Holding and answering the wait tool

With async tools on the Claude Messages API, an application answers a slow tool call with a `tool_result` whose `status` is `"running"` and sends the final result later. The wait tool is how Claude pauses for that result. It goes in `tools` alongside ordinary custom tools:

```python
{"type": "wait_20261101", "name": "wait", "max_wait_seconds": 600}
```

The API measures no timeout. It tells Claude that a single wait lasts at most 600 seconds, and the application has to apply that ceiling itself. Leaving a `wait` call unanswered for a while is called a hold.

A hold is appropriate only when every call in the response is a `wait` call. Its length is the smallest of the application's maximum and any integer `timeout_seconds` in the inputs of those calls. In Python, with `calls` as the response's `tool_use` blocks:

```python
MAX_WAIT_SECONDS = 600
limit = 0
if all(call.name == "wait" for call in calls):
    timeouts = [call.input.get("timeout_seconds") for call in calls]
    limit = min([MAX_WAIT_SECONDS, *(t for t in timeouts if isinstance(t, int))])
```

When other tools appear in the response, `limit` stays 0. The loop then gathers whatever has already finished without pausing.

After the hold, each `wait` call receives an ordinary `tool_result` with text that reports the state. "A result arrived." fits when a call finished, "No news. The wait ended after N seconds." fits when calls are still running, and "No call is running." covers the remaining case. In the following `user` message, results for the response's own calls come first, the `wait` answers among them. Late final results of earlier calls come after those.

The response itself is appended to `messages` only once the hold is over, together with these results. If an error struck during the hold, a response stored earlier would sit in the history with an unanswered tool call.